**Order of operations once the token budget is spent: wrap-up prompt first, or the paused response first?**

The paused response goes in first. In the budget pattern for threshold compaction on the Claude Messages API (beta `compact-2026-01-12`), `pause_after_compaction` makes the API return only the `compaction` block, with stop reason `compaction`. Append that content as an assistant message so the summary goes back to the API. Then compare your estimate, the compaction count times the trigger threshold, with the budget. If it has been reached, add a user message asking the model to finish. In Python:

```python
if response.stop_reason == "compaction":
    n_compactions += 1
    messages.append({"role": "assistant", "content": response.content})
    if n_compactions * TRIGGER_THRESHOLD >= TOTAL_TOKEN_BUDGET:
        messages.append({
            "role": "user",
            "content": "Please wrap up your current work and summarize the final state.",
        })
```